Priya runs claims operations at an insurer, and the AI agent her team built has passed its tests. Three weeks later it still isn't live, because legal, risk and the business sponsor each think someone else should say yes.

Anthropic's forward deployed engineering (FDE) playbook, described in Abby Sticha's December 7, 2026 article "How Anthropic's engineers turn ideas into AI agents," names this as one of two failure modes still common at go-live (Phase 4). With no single decision owner, several stakeholders each hold part of the decision, so go/no-go stalls and no one can make the call.

The second failure mode is that operations are not ready. No owner is named, no rollback trigger exists, and no team is trained. In regulated settings, the governance documents may also not reflect the new process. Priya should check for both.